OSS Scanner, Anthropic's opt-in service for scanning open-source projects, delivers vulnerability reports that come straight from the model. No human reviews or triages them along the way. Anthropic's announcement of Oct 8, 2026 stated two consequences of this arrangement. Scans are faster and more frequent, and a report from OSS Scanner can be wrong.